**Q: Is `managed-agents-2026-04-01` the only beta my script needs when it lists one user's scheduled deployments on a self-hosted Claude Managed Agents server?**

You need a second one. Filtering scheduled deployments (agents run at set times) by creator requires both `managed-agents-2026-04-01` and `self-hosted-2026-12-01`. If either is missing, your server returns every person's deployments.

The filter itself is the `created_by_ids[]` query parameter. Its value is the person's subject, percent-encoded. The subject comes from your identity provider: it's the `sub` claim, or whichever claim you chose with `subject_claim`.

If the script goes on to archive what it finds, have it check first that each result names the intended person as creator, since an unfiltered list contains other people's deployments too.